An owner who advertises on Google and uses Anthropic's Small Business plugin has two ways to get numbers to Claude, and neither is a native connector. One is a CSV export, which needs no connection at all. The other is a Zapier connection, limited to what its connected actions expose and offered a single time to owners who run ads there. The ad-manager skill specifies `build-connector` as the means of building that Zapier link to Google Ads.